# A conversation about putting an HTTPS server behind an MCP tunnel

Two engineers discuss the proxy for MCP tunnels on Claude Platform (research preview). The proxy forwards requests to upstream MCP servers named in its `routes` setting.

**Priya:** The search server answers at `https://203.0.113.10:8443/mcp`. Can I paste that into `routes`?

**Tomás:** Remove `/mcp` first. A path makes the config fail to load with `invalid upstream (must be scheme://host:port)`. The proxy picks a route from the hostname alone and passes the request path and query string along unchanged.

**Priya:** What about the address?

**Tomás:** It is outside the RFC1918 private ranges, and those are all the proxy may reach by default. Put it in `upstream.allowed_ips`, which takes IPv4 CIDR ranges or single addresses.

**Priya:** Could I set `upstream.disable_ip_validation: true` as well?

**Tomás:** The two are mutually exclusive, so you pick one. That flag removes upstream IP validation entirely.

**Priya:** Is the `https://` scheme handled automatically?

**Tomás:** Not with the defaults. `upstream.tls.ca_file` is unset and `upstream.tls.include_system_cas` is `false`, so the proxy has no trust anchor for the upstream's certificate. You must set at least one of them, either a CA bundle file or trust in the system CA bundle.

They settled on this fragment, with a placeholder hostname and file path:

```yaml
routes:
  search.tunnel.example.com: https://203.0.113.10:8443
upstream:
  allowed_ips:
    - 203.0.113.10
  tls:
    ca_file: /certs/upstream-ca.pem
```